The math-olympiad skill in Anthropic's anthropics/claude-plugins-official repository closes its "five things that change outcomes" with two pieces of advice. The fourth is to step back when the same gap appears twice, since the case split may be obscuring a unified argument; the skill adds, "Three lines sometimes does what twelve pages couldn't." The fifth is to say "no confident solution", on the grounds that being wrong and confident is worse than an honest abstention.